Two sister companies share one developer and one question: how to pass Claude Enterprise costs on to whoever incurred them. The property management arm bills building owners, and its staff often work in standalone chats and Cowork sessions. The design arm wants to count only what its tagged claude.ai projects cost.

They need different Usage and Cost Analytics API reports. The property managers fit chat and session tags, which label work outside projects in chats and in Claude Code and Cowork sessions. These tags suit an organization that charges costs back to departments or clients when some of the work isn't in a project. The developer groups that cost report by `tags.claude_apps[cost_code]`, swapping in the company's own tag key. Such reports are in beta for eligible Claude Enterprise organizations.

The design arm, which counts project tags alone, uses a report by project tag.